**Q: I designed against a trimmed crystal structure, and I'm worried the surface I hit isn't reachable on a real cell. Does binder-gauntlet look at that?**

Yes, that is check A9, native context, in the binder-gauntlet skill from Anthropic's anthropics/life-sciences repository. The skill warns that a design made against a bare, truncated crystal construct can target a surface that is glycan-covered or absent on the cell.

Claude reviews the target's UniProt entry for N-glycosylation sequons and annotated glycosites, disulfides, natural variants and isoform boundaries near the binder's footprint. It then re-predicts the leads against the full extracellular region, or the full domain architecture, instead of only the truncated construct. Finally it checks the binder's approach direction relative to the membrane and other domains.